What score does a case receive when a tool throws during an eval of a Claude application? The same question applies to a timeout, to unparseable output, to a reply clipped at `max_tokens`, to a failure of the grader itself, and to an API or rate-limit error still present after retries. If the runner quietly records any of these as 0, or quietly records a pass, next to genuine answers, the eval's headline number is contaminated.